**Q: To put a picture in a Zoom Team Chat card I'd use a component with type `image`, yes?**

No. In the Zoom plugin's message card reference, the media component is called `attachments`, and it shows an image with an optional link. The image address goes in `img_url`, and the link target goes in `resource_url`. An `information` object holds a `title` and a `description`, each of which is an object with a `text` field rather than a bare string.

```javascript
{
  "type": "attachments",
  "img_url": "https://example.com/image.jpg",
  "resource_url": "https://example.com/full-page",
  "information": {
    "title": { "text": "Image Title" },
    "description": { "text": "Click to view" }
  }
}
```

It is the only component that the reference lists under media.